A developer at a property-listing site is backfilling a data warehouse with Claude usage. She builds monthly ranges ending at 23:59:59 to avoid counting midnight twice, and she wants to begin with 2025.

The Usage and Cost Analytics API (beta) makes the first trick unnecessary. `starting_at` is inclusive and `ending_at` is exclusive, so September runs from `2026-09-01T00:00:00Z` to `2026-10-01T00:00:00Z`. October then starts at that same instant with no overlap. Timestamps are RFC 3339 and carry a UTC offset, which is the `Z` in these examples.

The 2025 backfill isn't possible. `starting_at` must satisfy two conditions: it must be on or after January 1, 2026, and it must fall within the last 456 days. Her earliest start is whichever of those two bounds is later. Both `GET /v1/organizations/analytics/usage` and `GET /v1/organizations/analytics/cost` follow these rules.